**Building a detail view for one consultation**

Users of a garden-design app can click any step in the agent's history. For steps where the agent got guidance from a stronger model, the developer wants a page showing what that model said and how it reasoned.

Half of that is possible in Claude Managed Agents (beta). Each consultation with the advisor model runs in its own thread, named `anthropic.advisor`, which appears in the session's thread list. Listing that thread's own events returns the advice as an `agent.thread_message_sent` event. On the session's event stream, the same advice is delivered to the primary thread as `agent.thread_message_received`.

The reasoning can't be shown, because advisor thinking is never surfaced. The advice is readable only when the advisor model returns plaintext, as Claude Opus 4.8 does; with `claude-opus-5-6`, every client surface gets a `[{"type": "redacted"}]` placeholder. Amazon Bedrock doesn't offer advisor models.